**Quick check on Botanical Garden in theme-factory: serif headings, sans body text?**

Correct. The Botanical Garden theme, part of the theme-factory skill in Anthropic's anthropics/skills GitHub repository, sets headers in DejaVu Serif Bold and body text in DejaVu Sans. Both fonts carry the DejaVu name, so the two differ in style: a bold serif for headers and a sans for running text. In the theme file, `skills/theme-factory/themes/botanical-garden.md`, the typography entries read:

```markdown
- **Headers**: DejaVu Serif Bold
- **Body Text**: DejaVu Sans
```

On a presentation slide, that means the heading goes in DejaVu Serif Bold and the text beneath it goes in DejaVu Sans.